When a response from Claude or another language model is slow to begin, there are several possible influences to consider: how complex the prompt is, what the network conditions are, how capable the hardware is, and how large the model is. Each of these can affect the delay between receiving a prompt and generating the first unit of output, the metric called time to first token (TTFT).